Suppose an application on Claude Platform started with Claude Opus 5.6 under the capability-first approach (begin with a highly capable model, then optimize). Its evaluations on demanding reasoning or long-horizon agentic work miss the target even with the effort parameter, which balances intelligence against speed and cost, set to `xhigh` or `max`. The next model to adopt in that case is Claude Fable 5.2.